Claude's monthly recap is built from the user's recent chats, Claude Code sessions, and Cowork tasks in the cloud. Chats on all of the user's devices are included, though the recap is designed to leave some out, such as incognito chats. A line on the page says which sources were used, for example: "Based on your Claude chats, cloud Claude Code sessions, and cloud Cowork tasks, not sessions or tasks that run only on your computer." The recap is available on Free, Pro, Max, and Ultra plans while memory is on.